What is the Azure counterpart of US-only inference on the first-party Claude API? On the API, a request sets `inference_geo: "us"` and pays 1.1 times the standard token prices. For Claude in Microsoft Foundry, the choice is made on an Azure-hosted deployment, and the identical 1.1x factor follows. The deployment type to pick is US Data Zone Standard, under which inference stays within the United States.